**Q: Retool plugin for Claude: folders, environments and org details are covered too, yes?**

Yes, the Retool plugin's listing in the Claude marketplace includes five tools for those areas. Folders have `retool_list_folders` and `retool_get_folder`. Environments follow the same pattern with `retool_list_environments` and `retool_get_environment`. The organization has a single tool, `retool_get_organization`. All five are named as list or get tools. They belong to the plugin's set of 23 tools, which also covers resources, apps, workflows, users and user invites in the Retool workspace that the plugin connects to Claude.